The usage and cost reports in the Anthropic Go SDK gained chat and session tags in version 2.22.0 (2026-12-14), which also put Claude Meetings into the reports' product filter. Version 2.25.0 (2026-12-18) added Claude Science to that filter. It expanded analytics too: user analytics received connector file upload and download counts, and the analytics users report received each user's tagged request count.